**Q: Timer question. When refreshing a 5-minute prompt cache on the Claude API, do I count from when the last response finished?**

Anthropic's tests counted from the start of the previous request. Every 4 minutes on that clock, the client sent a keep-alive request: the unchanged prompt prefix again, with `max_tokens: 0`, so the 5-minute cache survived the pause.

Plan for lost requests too, because a missing keep-alive can let the cache expire. In the Claude Fable 5.2 test, the client sometimes stopped waiting for a keep-alive request. Each time that happened, the cache expired and the following keep-alive request wrote the prefix to the cache again instead of reading it.